# Design Note: A Federation Rule Inventory Built from Claude API Compliance Activities

This inventory keeps one row per OIDC federation rule, using activities from GET `/v1/compliance/activities`. A federation rule lets tokens from a trusted external identity provider, called an issuer, authenticate as a target.

**Creating rows.** A `platform_federation_rule_created` activity opens a row keyed by `federation_rule_id` (such as "fdrl_..."). The other non-optional fields are `actor`, `federation_issuer_id` for the trusted issuer, `applies_to_all_workspaces` as a boolean, `oauth_scope` and `target_type`. We store `target_type` as free text instead of an enum. Its typical values are "service_account", "user" and "oauth_app", but an unrecognized kind arrives verbatim.

**Scopes.** The `oauth_scope` string is split on spaces into the OAuth scopes that minted tokens carry, such as "workspace:inference" or "org:admin". An empty value is expected for "oauth_app" rules, which issue no tokens.

**Matchers.** Both `match_audience` (the token audience, if set) and `match_subject_prefix` are optional and nullable. The second one tests the token's `sub` claim. Despite its name, it is an exact match unless the value ends with `*`, as in "repo:acme/*", which makes it a prefix match. The inventory preserves empty strings and labels them, since an empty value matches any subject.

**Updating rows.** A `platform_federation_rule_updated` activity names the rule in `federation_rule_id` and may include `updates`, whose entries have `type`, `current_value` and `previous_value`. The handler accepts all fifteen types: `applies_to_all_workspaces`, `attributes`, `description`, `match_audience`, `match_claims`, `match_condition`, `match_subject_prefix`, `name`, `oauth_scope`, `target_id`, `target_lookup_attr`, `target_type`, `token_lifetime_seconds`, `unspecified` and `workspace_id`.

**Closing rows.** When `platform_federation_rule_archived` arrives, the row whose ID equals its `federation_rule_id`, the tagged ID of the archived rule, is marked archived.